**Keeping a cloud agent's permissions small and its traffic auditable**

A Claude Code or Agent SDK agent running in the cloud should hold only minimal IAM permissions on its service account. Where possible, its sensitive access goes through an intermediary instead. That intermediary checks each request, holds it to a domain allowlist, adds credentials, and passes it on to the external API, and it is also the place to log all traffic for audit. The component doing this work is a proxy, for example Envoy with the `credential_injector` filter.